Three teams at a hotel chain are rebuilding a Python guest-review responder in Go, PHP and TypeScript. The original gives its Okta token to the Anthropic SDK through `identity_token_provider`, and nobody can find that name in the other SDKs.

The feature is Workload Identity Federation, in which an Okta-issued JWT is exchanged with Anthropic for a short-lived access token. The option that receives the Okta token is spelled differently in each Anthropic SDK language:

- Python: `identity_token_provider`
- TypeScript: `identityTokenProvider`
- PHP: `identityProvider`
- C#: `IdentityTokenProvider`
- Go: `option.WithFederationTokenProvider()`
- Java: `IdentityTokenConfig`
- Rust: `.identity_token()`

So the Go team uses `option.WithFederationTokenProvider()`, the PHP team `identityProvider`, and the TypeScript team `identityTokenProvider`. Where the option takes a token provider, the SDK calls it whenever the Anthropic access token nears expiry, and the provider should hand back a fresh Okta token.